API version `2026-10-21` of the Claude API drops support for three request parameters: `temperature`, `top_p` and `top_k`. If even one of them appears in the request body, the response is a 400 `invalid_request_error`. The rule covers every model, so the value of `model` makes no difference. During a migration to this version, delete lines like the last one below.

```json
{
  "model": "claude-sonnet-4-6",
  "max_tokens": 1024,
  "temperature": 0.5
}
```

With `messages` added and `temperature` removed, this request no longer trips the check.